A freelance developer named Tomasz has installed the Zoom plugin for Claude, a partner-built plugin in Anthropic's knowledge-work-plugins repository. His client wants customers to link their Zoom accounts to a booking app, and Tomasz wonders which parts of the plugin apply to the job.

The plugin's guide "Building a SaaS App with Zoom OAuth Integration" draws on three of the plugin's skills. The primary one is `oauth`, which covers the User OAuth authorization flow, token management and PKCE. The second, `zoom-rest-api`, covers the meeting and user API endpoints. The third, `webhooks`, covers deauthorization notifications, which tell the app when a user has revoked access. The guide lists only `oauth` and `zoom-rest-api` as required skills. Tomasz would turn to `webhooks` when he reaches the edge case of a customer disconnecting the app.